People whose email address is on Outlook.com, Hotmail, Live, or MSN can give Claude access to their own Outlook and OneDrive. Any of those four kinds of personal Microsoft account qualifies, and the change is aimed at individual Claude accounts. Anthropic published the news in its Claude changelog under the heading "Connect a personal Microsoft account to Claude".